**Five mistaken beliefs about Compliance API records and keys**

*"Only the Console page can tell me whether the Compliance API is on."* For a Claude Console organization that is linked to a Claude Enterprise parent and uses Enterprise Frontier Safeguards (EFS), the page at `platform.claude.com/data-controls/compliance` shows the **Compliance API** toggle locked on. A script can get the same answer from the Admin API's Get Compliance Settings endpoint, called with the Console Admin API key created after the terms were accepted: `state.type` is `enabled`.

*"Once it's on for my organization, my members' sign-ins are recorded."* Sign-ins and group changes belong to the parent organization, and they aren't recorded while the parent's Compliance API is off. If the parent turns it on, recording starts for all linked organizations. A parent key can then read the EFS organization's activities, earlier ones included.

*"A new key means paging from the beginning."* Pagination cursors are tied to the organization, so cursors saved under the old key keep working after a rotation.

*"No `compliance_api_accessed` entries means the leaked key was never used."* Certain Compliance API calls, even successful ones, produce no activity. Delete a leaked Compliance Access Key or Admin API key at once and rotate the downstream credentials it could reach. Still run the audit: query the Activity Feed with `activity_types[]=compliance_api_accessed`, and keep entries where `actor.type` is `api_actor` and `actor.api_key_id` matches the key.

*"That one query covers everything an Admin API key did."* Its Admin API calls carry other activity types. Query again without the filter, and select entries where `actor.type` is `admin_api_key_actor` and `actor.admin_api_key_id` matches. Expect that ID's prefix to differ from the prefix of the key's `api_key_id`.